The built-in `websearch` server in Claude Desktop on third-party (3P) connects to a search provider. When built-in web search is configured, the perimeter firewall must allow that provider's host: `api.search.brave.com`, `api.tavily.com`, `api.exa.ai`, or the host of the configured `customUrl`. Image search with Brave adds one more requirement, `imgs.search.brave.com`. The named hosts use HTTPS on port 443, and rules by hostname (SNI) are sufficient.